# How to run a synthesis with the Design plugin's `/research-synthesis` command

These steps use the research-synthesis skill from Anthropic's Design plugin (repository anthropics/knowledge-work-plugins).

**1. Install the plugin.**

```bash
claude plugin marketplace add anthropics/knowledge-work-plugins
claude plugin install design@knowledge-work-plugins
```

**2. Gather your data.** You can supply app store reviews, NPS/CSAT responses (Net Promoter Score and customer satisfaction ratings), support tickets or feedback, usability test recordings or notes, interview transcripts or notes, and survey results. Survey results may be a CSV or pasted data.

**3. Invoke the slash command.** Its usage line is:

```
/research-synthesis $ARGUMENTS
```

The argument hint shows what goes in place of `$ARGUMENTS`: "<research data, transcripts, or survey results>".

**4. Read the report.** The skill's template is a Markdown document. A header gives the study name, the method (interviews, survey or usability test), the number of participants, the date range and the researcher. Seven sections follow in this order:

1. Executive Summary, a 3-4 sentence overview of key findings
2. Key Themes
3. Insights → Opportunities
4. User Segments Identified
5. Recommendations
6. Questions for Further Research
7. Methodology Notes

**5. Use a knowledge base, if one is connected.** This step is conditional. When a tool filling the `~~knowledge base` placeholder is connected, the skill instructs Claude to look for prior research studies and findings to compare against, and to publish the synthesis to your research repository. The plugin's commands also work standalone, without connectors.